Model deprecations, at https://platform.claude.com/docs/en/about-claude/model-deprecations, answers two questions about any Claude model: what its lifecycle status is, and what retirement commitment applies to it. Its scope is the whole Claude family rather than a single model. Claude Sonnet 5.5 illustrates the two kinds of information involved: its status is "Active (legacy)", and its retirement is committed to come no sooner than September 28, 2027.